**ctrl-y in Claude Code**

ctrl-y is a readline-style shortcut in Claude Code that pastes deleted text. It was added in version 2.0.49, released on November 21, 2025. The release listed one other change, which improved the clarity of the usage limit warning message. An installed version can be checked by running `claude --version` in a terminal.